A stateless or serverless MCP server, or a simple client, is well served by event delivery in which the server keeps nothing per client. The client asks for new events repeatedly, sending `{name, arguments, cursor}` and receiving `{events, cursor, nextPollMs}`. Its opening request uses a `null` cursor; each later one reuses the cursor just returned, after a pause of `nextPollMs`, which the server recommends. This is the poll mode of the Beta MCP Events extension, called through `events/poll`.